**Where meeting data lives between Zoom webhook events**

Tracking a Zoom meeting from `meeting.started` to `meeting.ended` means keeping its data across several separate webhook requests. A simple option is a `Map` held in memory and keyed by meeting ID, so that each handler can look up the record with `meetingState.get(meetingId)`. For production, the example's own advice is to use a database instead. That map is named `meetingState`, and it appears in Step 3 of the "Meeting Details with Event Subscription" use case in the partner-built Zoom plugin from anthropics/knowledge-work-plugins.